**Which spelling of a tag key do report rows use?**

*My script reads the tag value by the name I typed from memory, and every row comes up blank.*

Rows use the spelling under which the tag key is stored. In the Usage and Cost Analytics API's beta reports by project tag (beta header `analytics-usage-cost-2026-08-24`), code that reads the value with another spelling finds no tag value on any row. Inspect one row's `tags` and copy the key from it.

Also confirm that the request groups by a tag, because `tags` is `null` on every row otherwise. When the spelling and the grouping are both right, turn to the expected causes of some rows having no project or no tag value, such as usage outside a project.